Anyone holding access to a retired Amazon S3 bucket and its key may still be able to read Enterprise Frontier Safeguards (EFS, beta) files in it, such as Transcripts, Safety Cases, and the responses your team wrote. A full emptying, covering earlier versions of files as well as current ones, is therefore needed before the bucket serves as customer-owned storage a second time. The reason is that on Claude Platform, deleting a storage destination leaves the bucket's contents entirely untouched.